**We do competitor teardowns every quarter. How do I keep the rubric from getting lost between rounds?**

*I'm using Claude Cowork with a local folder of screenshots and our scoring rubric, and I expect to repeat this often.*

Create a project from that working folder. The working folder is the one on your machine that holds the competitor screenshots, help-center PDFs, your own screens and the heuristic rubric, and that you gave Claude access to in the Claude desktop app. Making a project from it keeps your rubric and memory attached. This step is recommended in Claude Cowork for anyone who runs teardowns regularly, which a quarterly cycle like yours qualifies as.